Model IDs on Claude Platform on AWS, the Anthropic-operated Claude offering reached through an AWS account, are identical to the IDs on the first-party Claude API. Claude Opus 5.6 is `claude-opus-5-6` on both. The IDs are plain strings: Claude Platform on AWS uses neither Bedrock-style ARNs (Amazon Resource Names) nor an `anthropic.` prefix in the `model` field.